**I'm new to product management and have to write my first requirements doc. Our company uses Craft.io. Can Claude help me write it and then split it into smaller pieces for the engineers?**

It can, through what Craft.io's Claude marketplace listing calls the specs capability. With the Craft.io integration connected, Claude drafts PRDs, which are product requirements documents, and breaks them into user stories, the smaller pieces you are describing. The listing says Claude does this with full awareness of your feedback, your OKRs (objectives and key results) and your existing work items in Craft.io. It also describes the PRDs that Claude drafts as grounded in real customer evidence.